**cma-sandboxes (Helm chart)**

`cma-sandboxes` is the Helm chart for the Kubernetes recipe in the anthropics/anthropic-cli repository, where it lives under `sandboxes/kubernetes/chart`. Its unit of installation is narrow: one Helm release, meaning one installed instance of the chart, puts the sandboxes of a single environment into a single Kubernetes namespace. The recipe's install guide sits one directory up, in `sandboxes/kubernetes`, and covers how to create the things that the chart expects to find already in place.